A `message_delta` event tells the client of a Claude Messages API stream about top-level changes to the final `Message` object. A stream contains one or more of these events. Their `usage` field needs care: the token counts in it are cumulative, so adding the figures from several `message_delta` events together produces a wrong total.